**When the Outlook add-in says it "can handle" some emails during triage, has it already answered them?**

It has not. When Claude for Outlook triages your unread inbox, it puts some messages, such as those needing only a short acknowledgment, into a group of items Claude can handle. Each of these comes with an action that Claude proposes, and the replies get written only when you say so. A prompt like "Draft replies for everything you can handle" gives that go-ahead.

Even then, the results are drafts for your review. The add-in never sends mail, so each reply waits unsent in Outlook until you click Send.